Good upkeep of API keys in a Claude Console organization starts with meaningful names and descriptions, for workspaces as well as keys. From there, watch how keys are used and rotate them periodically. Replacement keys are created in the Claude Console, since the Admin API cannot create them. To learn when each existing key expires, audit the field that the Admin API reports for this purpose, `expires_at`.